A secrets manager is the right home for `ANTHROPIC_ENVIRONMENT_KEY`, the environment service key that lets a self-hosted Claude Managed Agents worker (beta) poll its work queue and submit results. Environment files and sandbox images are the wrong places for it. Both storing the key and rotating it are your tasks, and rotation should not wait for proof: replace the key immediately once you suspect that it has been exposed.